To drop a slow request for guidance while leaving everything else alone, aim the interrupt at the advisor's thread. In Claude Managed Agents (beta; advisors unavailable on Amazon Bedrock), an untargeted, session-level `user.interrupt` terminates the advisor thread before any advice is delivered. Failed or interrupted consultations never fail the turn, as the agent simply continues after a generic failure notice. The narrow version, which abandons only that consultation, is a `user.interrupt` carrying the advisor thread's `session_thread_id`, written `sessionThreadId` in Java, `sessionThreadID` in PHP, and `SessionThreadID` in C# and Go.